**Q: Sorting job titles is the use I've read about. What else does Aura Intelligence's Claude-powered system do?**

Anthropic's case study lists six jobs handled by the solution that Aura Intelligence built with Claude in Amazon Bedrock:

- Title classification across industries with context preservation
- Automated report generation
- Anomaly detection in workforce trends
- Sentiment analysis of company reviews
- Multilingual data processing and translation
- Real-time analysis of hiring and exit patterns

Context preservation in the first item addresses Aura's original problem, which was that a title such as Vice President typically signals a mid-level position at a bank but senior leadership in tech.